**Updating the memory summary from a Claude chat**

The memory summary in Claude's legacy memory, used by a small number of Team and Enterprise organizations, can be changed from inside a conversation. The user tells Claude what to remember, and Claude updates the summary without the user leaving the chat. An edit made this way applies immediately to the next conversation. There is no need to wait for the daily synthesis, the automatic summary of chat history that refreshes every 24 hours.